**`has_more` and `limit` in the Compliance API Activity Feed**

`has_more` is the value that tells a client when to stop paging through the Compliance API Activity Feed. A page can hold fewer than `limit` activities, so keep requesting pages until `has_more` is `false`. This warning accompanied a December 8, 2026 change: keys restricted to one organization began returning sign-ins, sign-outs and changes to the parent organization's security settings. The rollout reached parent organizations gradually, and keys for the parent organization returned the same activities as before.